A soft delete of a Zoom clip is performed by sending a DELETE request to `/clips/{clipId}` in the Zoom Clips API.

```
DELETE /clips/{clipId}
```

In `clips.md`, the Clips reference of the partner-built Zoom plugin for Claude, this endpoint carries the summary "Delete a clip(soft delete)". It is grouped under the Single tag, and its operation ID is `DeleteClip`.